A chess-coaching site offers a quick hint and a deep game analysis, and wants Claude to work at its highest intensity for the second. The developer saw that the model supports effort in general and assumed every level was therefore available.

Effort levels are reported one by one. In the Claude Models API, a model's `capabilities.effort` holds a separate entry per level: `caps.effort.max.supported` checks effort `max`, and matching entries exist for `low`, `medium` and `high`. With the Python SDK:

```python
m = client.models.retrieve("claude-opus-4-8")

if caps := m.capabilities:
    deep_ok = caps.effort.max.supported
    quick_ok = caps.effort.low.supported
```

The guard is needed because `capabilities` may be `None`. The site should check the exact level that each mode plans to use. For Claude Opus 4.8, the Models API response marks both `low` and `max` as supported.